How can a program tell that Claude wants to touch the screen instead of answering? A developer automating a bakery chain's desktop recipe-costing program has been searching Claude's prose for phrases like "I'll click", and the check misses half the cases.

The computer use toolset (`computer_toolset_20260801`) on the Messages API signals this in structured fields. When Claude Opus 5.6 acts on the desktop, the response's `stop_reason` is `tool_use`, and its `content` holds at least one `tool_use` block. Each block's `name` is a member tool, meaning one of the toolset's individual actions such as `left_click`, `type` or `screenshot`, and each block is marked `"toolset_name": "computer"`:

```json
{
  "type": "tool_use",
  "id": "toolu_017nJn3RgSCkTMwuZDb4uUov",
  "name": "screenshot",
  "toolset_name": "computer",
  "input": {}
}
```

Test `stop_reason` first, then read all the blocks, since there may be several.